**`defaultModelEffort` with a level the model lacks**

`defaultModelEffort` is the Claude Desktop on 3P (third-party) key, available since version 2.110.0, that sets the starting effort level of the default model to `low`, `medium`, `high`, `xhigh`, or `max`. If the default model does not offer the level named, the app uses the nearest lower level that the model does offer. When no lower level exists, the app uses the model's lowest level. For example, `max` on a default model whose levels stop at `high` becomes `high`.